A concert listing returned by Claude structured outputs should name one performer or more and give its day as a date. The Claude Java SDK can carry both constraints into the schema it derives from a class:

```java
import io.swagger.v3.oas.annotations.media.ArraySchema;
import io.swagger.v3.oas.annotations.media.Schema;

static class Concert {
    @ArraySchema(minItems = 1)
    public List<String> performers;

    @Schema(format = "date")
    public String day;
}
```

The list constraint comes from `@ArraySchema` and the string format from `@Schema`, two Swagger Core (OpenAPI 3) annotations.